**Q: My understanding is that the "Unidentified Addresses" tab in TRES Finance and the `accountTxsSummary` GraphQL query draw on the same data. Correct?**

Yes. According to the `tres-export-3rd-party-contacts` skill in the TRES Finance plugin for Claude Code, `accountTxsSummary` called with `identificationState: "UNIDENTIFIED"` is the same query the TRES UI uses for the "Unidentified Addresses" tab, which sits under Accounts.

With that setting, the query already leaves out the organization's own wallets. What comes back is limited to external counterparty addresses that have not been named yet, and that set is what the skill fetches to build its contacts workbook.